# Help desk Q&A: Claude Desktop organizations and the account menu

These answers are for support staff at an organization that uses the Enterprise Admin Console.

**"The app opened in my other organization, and I clicked Not now. Where did the prompt go?"**
A user who also belongs to an organization without the admin console lands there first and is offered **Switch and restart** or **Not now**. After **Not now**, that device never repeats the question. The account menu still offers the switch.

**"My other organization vanished from the menu."**
With **Require this organization in Claude Desktop** on, a user inside our organization sees another organization only if it has that switch on too. When **Block other accounts after a member signs in** is also on and the app runs on our configuration, the other organization must additionally be allowed.

**"A partner's block keeps me from switching to us."**
The partner's administrators need to add our ID to their **Allowed organizations** list. Our ID is the **Value** under **Desktop sign-in** on the **Connection** page. A partner that does not use the admin console finds the list in **Organization settings > Organization and access**, under **Security**.

**"It says Waiting to switch to the required organization."**
This message, like "Couldn't switch to the required organization", means standard Claude Desktop could not move the account to one of its allowed organizations. The app retries by itself. Reopening it, or logging out and signing in again, is also an option.

**"My Code session shows Organization not allowed on this computer."**
In standard Claude Desktop, this appears when a Code session or a task tried to start in a disallowed organization. Versions from 4.23118.0 and before 6.6395.0 display "Couldn't verify your sign-in" for the same case.